`axt-verify`, the verifier for the Access Transparency transparency log (beta), exits with status `1` when your log has started writing a leaf version that the installed release cannot rebuild. Every event whose leaf has that version is reported as a verification failure, including events carrying none of the version's optional fields. Leaves in versions the release does rebuild verify as usual. Running a release that rebuilds the new version against the same `--state` file clears the failures, and the append-only check resumes where your last run stopped.